**Q: I keep seeing "ZDR" in Claude feature tables. What does it stand for, and how does PDF support line up with it?**

ZDR is short for zero data retention. Claude's PDF support is eligible for it, and the applicable endpoint is `/v1/messages`, the Messages API endpoint. The eligibility carries a qualifier: restrictions apply to Covered Models. PDF support itself is available on every Claude model, but that doesn't mean zero data retention applies to every model without limits. If the model you send PDFs to is one of the Covered Models, look up those restrictions instead of reading the eligible status as unconditional.